A developer at a bicycle rental company keeps a rollout checklist for the connection between Claude and the fleet maintenance system. In her draft, the deploy command runs the instant a colleague messages that the new signing authority is uploaded.

The checklist needs a pause there. After an Owner adds a new certificate authority (CA) to an MCP tunnel in Claude Enterprise that uses your own certificates, wait 1 minute before deploying a server certificate from it. A new CA can take time to apply, and requests fail unless the CA is active on the tunnel.

Her corrected order has five steps. She prints the SHA-256 fingerprint of `ca.crt`. The Owner adds the file with **Add certificate** on the tunnel's page. They compare her fingerprint with the one in the new row. She waits 1 minute. Then she continues with the deployment.